**Response shape of List Tunnel Certificates**

List Tunnel Certificates (`GET /v1/organizations/tunnels/{tunnel_id}/certificates`), a deprecated beta endpoint of Anthropic's Admin API, returns an object with two top-level fields. `data` is an array of `BetaOrganizationTunnelCertificate` objects, one for each certificate listed for the MCP tunnel. `next_page` is an opaque cursor string for the next page, or `null` if there are no more results. The endpoint is superseded by `/v1/tunnels` on the Claude API and will be removed after a migration window.